Closing Claude Desktop's Browser pane to outside websites, for people and Claude alike, still allows Code tab localhost previews. The block has two further effects: Cowork and chat lose the built-in browser, and scripts don't run in HTML files that users open during SSH or WSL sessions (in the file pane, from Claude Desktop v7.37095.0 onward). Administrators apply it with the managed setting `disableBrowserExternalNavigation`, using an unquoted boolean because a quoted `"true"` does nothing:

```json
{ "disableBrowserExternalNavigation": true }
```